**Teaching a commit message format through an Agent Skill**

To get commit messages in a house style, an Agent Skill on Claude Platform can show change descriptions next to finished messages. The input "Added user authentication with JWT tokens" maps to a header and a detail line:

```
feat(auth): implement JWT-based authentication

Add login endpoint and token validation middleware
```

After further pairs, one sentence sums up the convention: "Follow this style: type(scope): brief description, then detailed explanation." Several samples capped by a short rule are an application of the examples pattern.